`mcp_authentication_failed_error` and `mcp_connection_failed_error` are the two `session.error` types that Claude Managed Agents (beta) uses for Model Context Protocol (MCP) server failures.

- `mcp_authentication_failed_error`: the server rejected the credential from the attached vault (a registered collection of credentials), the server required authentication when no matching credential was configured, or an OAuth token refresh failed.
- `mcp_connection_failed_error`: the server could not be reached because of a network error, a timeout or a non-authentication HTTP failure, or the organization turned off the MCP connector.